**Q: What baseline should I compare against during an incident: an hour ago, last week, or something else?**

That depends on the question being asked. The `incident-investigate` checklist in Anthropic's claude-tag-oncall plugin says to pick the control, meaning the comparison period, that matches it.

For "is this level unusual?", compare with the same hour on previous same-weekdays. Traffic has a daily and weekly shape, so setting 09:00 Monday against 08:00 Monday proves nothing.

For "when did it start?", the right control is the minutes just before onset, because that is where the step shows.